**install.sh, install.ps1 and install.cmd with no argument**

The Claude Code native installer has a script for each environment, and running any of them without an argument installs the latest version, which is the default.

`install.sh` serves macOS, Linux, and WSL:

```bash
curl -fsSL https://claude.ai/install.sh | bash
```

`install.ps1` is for Windows PowerShell:

```powershell
irm https://claude.ai/install.ps1 | iex
```

`install.cmd` is for Windows CMD, where the command downloads the script, runs it, and deletes it:

```batch
curl -fsSL https://claude.ai/install.cmd -o install.cmd && install.cmd && del install.cmd
```